**Message threads after a Claude API refusal**

Message threads on the Claude API have a rule for refusals: after a response with `stop_reason: "refusal"`, the application should start another thread. The SDK's thread helper does this automatically, so code that uses the helper needs no step of its own to begin the new thread. The rule has an exception for a declined summary, the case in which safeguards refuse the call that writes a summary.